On Tuesday, a consultant named Viktor had Claude produce several long, chart-heavy animations for a client workshop. Later that day he noticed he was much nearer his plan's cap than after a normal stretch of questions and drafting, even though he had sent only a handful of prompts.

Those animations explain it. They came from Claude Motion, which is in beta on Team and Enterprise plans, and Motion counts toward the plan's usage limits just as the rest of his work with Claude does. An animation that is longer or more complex consumes more of the limit than a typical message.

Viktor can take this into account when planning a busy day. Stating roughly how long an animation should be is recommended in a Motion prompt anyway, along with who will watch it and where it will play.